**Q: I counted three `StructuredOutput` calls from one `query()` in the Claude Agent SDK. I thought the agent answered exactly once. Is my loop firing twice or something?**

Several calls for one query are normal. `StructuredOutput` is the tool Claude Code adds when you set `outputFormat` (TypeScript) or `output_format` (Python), and the agent submits its answer object through it. If that object doesn't match your schema, the matching `tool_result` block carries `is_error: true` rather than the text `Structured output provided successfully`, and the agent calls `StructuredOutput` again with a new attempt.

Look at the `tool_result` for each of your three calls to see which attempts were rejected. Retries are limited: when no valid output remains after multiple attempts, the result message has the subtype `error_max_structured_output_retries`.